**Q: Were citations and CRM integrations already part of the Claude Team plan on launch day?**

Not on launch day. In its May 1, 2024 announcement of the Claude Team plan, Anthropic described them as upcoming, saying it would release additional collaboration features "in the coming weeks." It named three: citations from reliable sources to verify AI-generated claims, integrations with data repositories like codebases or CRMs, and iterating with colleagues on AI-generated documents or projects. Anthropic said it would deliver these "while maintaining the highest standards of security and safety." All three were stated as plans at the time of the announcement.